# How to build a structured-output schema at runtime in PHP

Suppose the fields you want from Claude are held in a configuration array instead of a PHP class. Structured outputs, the Claude API feature that makes a response follow a JSON schema sent with the request, accept such a schema as plain data. These steps use the Claude PHP SDK.

1. Import `Anthropic\Messages\OutputConfig` and `Anthropic\Messages\JSONOutputFormat`.
2. Assemble the schema as an associative array. A contact extractor typically has `name`, `email` and `plan_interest` as strings and `demo_requested` as a boolean, lists all four in `required`, and sets `additionalProperties` to `false`, which every object needs.
3. Hand the array to `JSONOutputFormat::with(schema: ...)`, nest that in `OutputConfig::with(format: ...)`, and supply the result as `outputConfig:`. Named arguments are camelCase, and the model can be a string.
4. Pick out the `TextBlock`, throw if there is none, and decode its text.

```php
use Anthropic\Messages\OutputConfig;
use Anthropic\Messages\JSONOutputFormat;

$fields = ['name' => 'string', 'email' => 'string',
           'plan_interest' => 'string', 'demo_requested' => 'boolean'];

$schema = [
    'type' => 'object',
    'properties' => array_map(static fn ($type) => ['type' => $type], $fields),
    'required' => array_keys($fields),
    'additionalProperties' => false,
];

$client = new Client();
$message = $client->messages->create(
    maxTokens: 1024,
    messages: [[
        'role' => 'user',
        'content' => 'Extract the key information from this email: '
            . 'John Smith (john@example.com) is interested in our Enterprise plan '
            . 'and wants to schedule a demo for next Tuesday at 2pm.',
    ]],
    model: 'claude-opus-5-6',
    outputConfig: OutputConfig::with(format: JSONOutputFormat::with(schema: $schema)),
);

$textBlock = array_find($message->content, static fn ($block): bool => $block instanceof \Anthropic\Messages\TextBlock)
    ?? throw new \RuntimeException('Expected a text block in the response.');
$contact = json_decode($textBlock->text, associative: true);
```

With `claude-opus-5-6`, the text is JSON such as `{"name":"John Smith","email":"john@example.com","plan_interest":"Enterprise","demo_requested":true}`. Because of `associative: true`, `$contact` is a PHP array, so `$contact['demo_requested']` is the boolean `true`. If the configuration can produce schema features that structured outputs don't support, remove them first, since they return a 400 error.